**How many sessions can be grouped in one VS Code project?**

Ten thousand per project is the ceiling on grouped sessions, up from an earlier ceiling of 1,000. A user whose addition to a group would go past that number now sees a notice about it. Both the higher figure and the notice arrived in version 2.1.334 of Claude Code, Anthropic's agentic coding tool, and apply to its VS Code extension.